Two services at a furniture manufacturer share the work of mirroring claude.ai attachments. The first reads chats and puts bare IDs on a message queue. The second picks them up later and guesses, from each ID's opening characters, where to look up its details or fetch its bytes.

That guess is the design flaw. The Compliance API, which serves Claude Enterprise organizations, expects IDs to be treated as opaque strings whenever content is downloaded or metadata is requested. The right endpoint follows from where the ID came from, so the first service should send the origin along with the ID, for example a record of its own like this:

```json
{"source_array": "generated_files", "id": "claude_file_01Qm7RzKdTgWnYbVx3HcLpE5"}
```

The second service then routes on `source_array`. There is one exception to ignoring prefixes: the prefix matters when deleting files that Claude gave a user. Delete endpoints also require the `delete:compliance_user_data` scope.